**Briefing: reviewing external contributions with Claude Code Action**

**Purpose.** Claude Code Action can automatically review pull requests from selected authors only. Its documentation suggests this for external contributors, new team members, or developers who need extra guidance, with a sample in `examples/pr-review-filtered-authors.yml`.

**Configuration.** A job-level `if:` condition checks `github.event.pull_request.user.login` against chosen usernames:

```yaml
on:
  pull_request:
    types: [opened, synchronize]

jobs:
  review-by-author:
    if: |
      github.event.pull_request.user.login == 'developer1' ||
      github.event.pull_request.user.login == 'external-contributor'
    steps:
      - uses: anthropics/claude-code-action@v1
        with:
          prompt: |
            Please provide a thorough review of this pull request.
            Pay extra attention to coding standards, security practices,
            and test coverage since this is from an external contributor.
          anthropic_api_key: ${{ secrets.ANTHROPIC_API_KEY }}
```

**Forks.** Pull requests that come from forks are skipped unless the `allow_fork_prs` input is set to `true`.

**Variables in the prompt.** Standard GitHub Actions syntax lets a `prompt` reference any GitHub context variable. The documented examples fall into three groups:

- Numbers: `${{ github.event.pull_request.number }}` (PR number) and `${{ github.event.issue.number }}` (issue number).
- Titles, descriptions, comments and branch names: `${{ github.event.pull_request.title }}`, `${{ github.event.pull_request.body }}`, `${{ github.event.comment.body }}`, `${{ github.base_ref }}` (PR base branch) and `${{ github.head_ref }}` (PR head branch).
- Others: `${{ github.repository }}` (repository name) and `${{ github.actor }}` (the user who triggered the workflow).

**Warning.** Values in the second group can come from people without write access, the custom automations documentation cautions. Its advice is to prefer passing only numbers, such as the PR or issue number, and to let Claude read the remaining content with its tools. The documentation stresses this especially for public repositories.